A Model Context Protocol (MCP) server listing its resource templates under version 2026-07-28 puts them in `resourceTemplates`, an array of `ResourceTemplate` objects. Alongside that array it must send `resultType` for parsing, plus the caching fields `ttlMs` and `cacheScope`. It can add `nextCursor` for pagination, `_meta` for metadata, and other keys of its own. The object returned for `resources/templates/list` in this shape is `ListResourceTemplatesResult`.